**Worked Example: Reviewing the Books with Windsor.ai for Finance**

Suppose a bookkeeper's company takes payments through Stripe and keeps its accounts in QuickBooks Online. She wants to review both from Claude with Windsor.ai for Finance, a plugin made by Windsor.ai. This example matches each of her needs to a component of the plugin.

Her first need is access. The finance-get-started skill sets up the plugin and takes a user to a first answer. It handles signing in to the Windsor.ai finance MCP server and connecting or reconnecting Stripe, QuickBooks, PayPal, Xero, Chargebee or Braintree. She connects Stripe and QuickBooks.

Next she wants to see which invoices remain unpaid, so she runs this command:

```
/overdue-invoices
```

It lists unpaid and overdue invoices by customer and age. The command works from QuickBooks or Xero, so her QuickBooks account supplies the data.

Her third question is about expenses and profit and loss. That belongs to the quickbooks skill, which analyzes and updates QuickBooks Online through Windsor.ai. The same skill covers QuickBooks income, invoices, bills, payments, accounts and vendors.

Finally, she wants to check her Stripe payouts against her accounts. The plugin's finance-analyst component is intended for multi-step work across Stripe, QuickBooks, PayPal, Xero, Chargebee and Braintree, and reconciling payouts with accounting is one of its stated uses. Explaining a change in revenue is another.